`environments().list()` and `environments().retrieve(id)` sit under `client.beta()` in the Anthropic Java SDK and read environments for Claude Managed Agents, which is in beta. An environment is the named configuration, such as a cloud config with networking settings, that a session points to through `environmentId`. The example below calls `list()` with no arguments to get the environments. `retrieve(...)` takes one environment ID, a string that starts with `env_`, and returns that environment.

```java
var environments = client.beta().environments().list();
var env = client.beta().environments().retrieve(environment.id());
```